**Glossary: terms for handling refusals in Claude batch processing (Python SDK)**

**Batch processing.** The Claude Platform feature that takes many Messages API requests, runs them asynchronously and gives back one result for each request.

**Results.** The output of a batch that has ended. In the Python SDK you read them by iterating: `for entry in client.messages.batches.results(batch_id):`.

**Entry.** One item from that loop. Its `result` attribute describes the outcome of a single request.

**`succeeded`.** A value of `result.type`. It doesn't guarantee that the model answered the prompt, because a request declined by a safety classifier is also filed under this type.

**Refusal.** A request that a safety classifier declined. In batch results it is identified by the message's stop reason, the string `refusal`.

**Refusal check.** The two-part test that follows from the last two definitions. It confirms the result type and then inspects the stop reason:

```python
for entry in client.messages.batches.results(batch_id):
    result = entry.result
    if result.type == "succeeded" and result.message.stop_reason == "refusal":
        print(entry.custom_id)
```

This loop prints the `custom_id`, the identifier attached to each request, for every refused entry.

**Second batch.** A new batch made of the refused requests and addressed to another model. It is one of two ways to retry.

**Direct request.** The other way to retry: a normal Messages API request to the other model. It suits a small number of refusals because there is no batch to wait for.